Trying the Claude Console is the fallback when an Admin API request to invite, promote, change or remove an admin fails despite a correct setup, because the organization might not support managing admins through the API. First confirm that the credential is one allowed to manage admins and that the request comes from a permitted address, which matters for an `ant` CLI token when IP allowlisting is on. The response that calls for these checks is a 400 with no error code.